Replit chose Claude as the underlying model for its AI agent in 2024 and has stayed with it across multiple generations of Anthropic models, according to Anthropic's Replit case study. Michele Catasta, President and Head of AI at Replit, dated the decision to a specific release and gave his own view of the models that followed: "We made the choice back when Sonnet 3.5 came out, and since then Anthropic has had the best coding models on the market."